A mobile developer shows Claude-generated article digests in a small card. Many of them open with an introductory sentence before the actual content, so he has written string-trimming code to chop off the first line. Sometimes it removes real content instead.

The fix belongs in the prompt. The Claude Cookbook guide "Summarization with Claude" (August 2024) recommends crafting clear and specific summarization prompts and constraining the output with instructions such as "don't preamble". A preamble is the lead-in text that comes before the summary itself. He can replace a bare "summarize this" with a prompt that states exactly what he wants:

```text
Summarize the article below in three sentences for a busy reader.
Cover the main finding and who it affects.
Don't preamble.
```

After testing the new prompt on sample articles, he can check whether the trimming code is still needed.